# Walkthrough: from the first prompt to a background session in Claude Code

Ravi opens an interactive Claude Code session in his project. The prompt input holds a grayed-out example command, chosen from the project's git history and therefore reflecting files he worked on recently. He starts typing, which dismisses it, and asks for a two-part change.

After Claude responds, Claude Code suggests the second part as the next prompt, based on the conversation history. Ravi presses `Right arrow` (`Tab` works too) to place it in the input, then `Enter` to submit it.

While Claude works, he submits two more messages, and Claude Code queues them. He spots a mistake before they go out and presses `Up` from the first line of the input box. Both messages leave the queue and appear in the box, one per line, ahead of the half sentence he had been typing. He edits the text and presses `Enter`, and it is queued again as one entry. Clearing the box would have dropped it.

Next he queues `! git status` and presses `←` to move the session to the background. A notice starting with `Cannot open agents` appears and the session stays put. His plain message could have moved along and been read there in the order sent, but commands, `!` shell commands, and some messages, such as one carrying an IDE selection, can't move.

Because another entry is still queued, Ravi can't take the shell command back. He waits for it to run when the turn ends and presses `←` again, and the session moves. Had the blocker been a command rather than a `!` shell command, he could have taken it back and cleared the input box. A message that can't move would have meant waiting until Claude had read it.